**Q: I was told that every config file has to be thrown away after an MCP tunnel compromise in Claude Enterprise. True?**

Only in one case. If the old tunnel's banner said "This is a beta tunnel," the replacement needs new files. Otherwise, you can keep your Helm values or your Docker Compose `.env` for the replacement tunnel.

Files that you keep can't be used unchanged, because they have to carry the new tunnel's ID and domain. The timing is fixed: the Owner creates the new tunnel first, you then put its ID and domain in your files, and only after that do you install. Reusing files doesn't extend to credentials, so the new tunnel still uses new tokens and a new certificate authority (CA).